Out of 505 output tokens in a first Claude Opus 5.5 request, 163 were thinking hidden from the developer, and the input was 64 tokens. Input on the next request reached 583 tokens, slightly above the 569 that 64 and 505 add up to. Invisible reasoning was not discounted, because the Claude API measures a kept thinking block by the whole of the thinking. A blank `thinking` field does not shrink it.